**Deeper thinking, missing recaps**

A mathematics research assistant holds week-long proof discussions. Its developer had conversation summaries working at a 16,000-token limit, then turned Claude Opus 5.6's thinking up to the `max` level, and summaries began to go missing.

Effort, set with `output_config.effort`, is the main control for how much Claude Opus 5.6 thinks, and thinking counts toward `max_tokens` even when it isn't returned. For compaction, the beta summarizing feature on Claude Platform, 16,000 is the general minimum. At `xhigh` or `max` effort the minimum rises to 64,000, and the response should be streamed.

```json
"max_tokens": 64000,
"output_config": {"effort": "max"}
```

Put that limit on the summary request when compacting on demand. When compacting at a token threshold, put it on every request that turns compaction on, since a lower limit there can fail without an error.